**Answer order in async tools sessions**

Tool results and confirmations in a Claude Managed Agents (beta) session with async tools have almost no ordering rules. The client can send them while the session is `running`, in whatever sequence suits it. One case is strict: a custom tool call that needs confirmation takes its `user.tool_confirmation` event first and its `user.custom_tool_result` event second. Reversing the two gets the request a 400 error.